**`rbacGroups.members.list` and `rbacGroups.members.add` in the Anthropic TypeScript SDK**

`client.beta.organization.rbacGroups.members` is the beta resource for the membership of an RBAC (role-based access control) group. Its `list` method sends GET /v1/organizations/rbac_groups/{rbac_group_id}/members and returns a `BetaRBACGroupMembersPageCursor`. Its `add` method sends POST to that same path and returns a `BetaRBACGroupMember`. Each of the two takes the group's ID first and a params object second.

```ts
// client: Anthropic SDK client; params: the request's parameters
// GET -> BetaRBACGroupMembersPageCursor
await client.beta.organization.rbacGroups.members.list(rbacGroupID, { ...params });

// POST -> BetaRBACGroupMember
await client.beta.organization.rbacGroups.members.add(rbacGroupID, { ...params });
```